`AUDIO_CHANNEL` is the Zoom RTMS enum for audio channels, and it has two values. `MONO` is the default. `STEREO` carries a restriction in the RTMS data types reference of the Zoom plugin for Claude (anthropics/knowledge-work-plugins), which notes "Only with OPUS codec!" beside it. `OPUS` is one of the compressed audio codecs RTMS offers.

```
1  MONO    Default
2  STEREO  Only with OPUS codec!
```